**Message threads belong to their sender**

A message thread (beta header `message-threads-2026-08-12`) is a conversation that the Claude API stores briefly, and continuing it depends on who asks. A continue request from another organization or workspace, or from a user or service account other than the creator, gets a 404 with `thread_not_found`. A thread created with a workspace key (legacy) stays with that key. On Claude Platform on AWS, sign every request of the thread with credentials for the IAM role or IAM user that created it.